**Calling a tool is not speaking to the user**

When a Claude response holds only a tool call, the user has been told nothing. Anthropic's Python quiet-agent loop (beta, thinking `display: "updates"`) recognizes two kinds of content as speech: a `text` block that has text, and a `thinking` block that has text, the latter printed with `[update]` in front. A `tool_use` block yields a tool result and nothing more. Guarded cases of a `match block.type` statement over `response.content` make the distinction and record it in `spoke`:

```python
match block.type:
    case "text" if block.text:
        print(block.text)
        spoke = True
    case "thinking" if block.thinking:
        print(f"[update] {block.thinking}")
        spoke = True
```